**Running a script each time `data.csv` changes**

For a script to process a file after it's modified, it first has to learn which file that was. Claude Code passes JSON to a command hook on stdin, and the absolute path sits in `file_path`:

```bash
#!/bin/bash
FILE=$(jq -r .file_path)
```

Save the script, here `/path/to/normalize-line-endings.sh`, and make it executable. Then point a `command` handler at it, with `data.csv` as the matcher, under the `FileChanged` event:

```json
{"hooks": {"FileChanged": [{"matcher": "data.csv", "hooks": [{"type": "command", "command": "/path/to/normalize-line-endings.sh"}]}]}}
```